Every Monday a second-year immunology PhD student scrolls through new manuscript listings and pastes promising titles into a spreadsheet. Half of them turn out to be outside her field.

Claude's bioRxiv connector can take over that search. Its `search_preprints` tool finds preprints (manuscripts shared before peer review) by date range, by subject category such as neuroscience, genomics or immunology, or by recent submissions. Each result comes with the DOI, title, authors, abstract and category, so she can judge relevance from the abstract. If she is unsure which category to filter on, the `get_categories` tool lists all 27 bioRxiv subject categories, from animal behavior to systems biology. She can first ask Claude to list the categories, then ask for immunology preprints posted in the past week. A narrower prompt looks like "Show me the latest CRISPR gene editing preprints in the molecular biology category".